**I've seen Claude upload examples with a tuple, others with `Path(...)`, and one with a bare `open()`. Which of these is correct, and are the others outdated?**

All three are current. In the Python SDK (0.124.0 or later, no beta header), the Files API call `client.files.upload()` accepts its `file` argument as a `(filename, content, content_type)` tuple, as a `pathlib.Path` or other `PathLike`, or as an open binary file object:

```python
from pathlib import Path

uploaded = client.files.upload(
    file=("report.pdf", open("report.pdf", "rb"), "application/pdf"),
)
# or: client.files.upload(file=Path("report.pdf"))
# or: client.files.upload(file=open("report.pdf", "rb"))

print(f"File ID: {uploaded.id}")
print(f"Size: {uploaded.size_bytes} bytes")
```

The tuple states the filename and content type explicitly, and a path is read for you. Whichever form you pick, `uploaded.id` holds the file ID to use as `file_id` in messages, and `uploaded.size_bytes` holds the size in bytes.